Claude Opus 5.6, a high-resolution-tier model priced at $4 USD per million input tokens, costs about $5.18 USD for 1,000 images of 1000x1000 px. The figure comes from 1,296 visual tokens (28×28-pixel patches) per image multiplied by the input-token price. At 3840x2160 px, where each image takes 4,784 tokens, 1,000 images run to about $19.14 USD on that model. Claude Haiku 4.5, a standard-tier model at $1 USD per million input tokens, handles the 1,000 images of 1000x1000 px for about $1.30 USD.